Sometimes the queries an agent searches for and the URLs it opens have to stay in the operator's hands. On self-hosted Claude Managed Agents, the built-in `web_search` and `web_fetch` tools don't meet that condition, because the inference provider performs each search and fetch. An operator with this requirement supplies web access a different way: through the operator's own MCP server.